**Headers of Retrieve a Credential (Claude API, beta)**

Retrieve a Credential, the Claude API beta endpoint that fetches one credential from a vault with `GET /v1/vaults/{vault_id}/credentials/{credential_id}`, accepts three headers, each marked optional. `anthropic-version` takes a string. `anthropic-beta` takes an array of AnthropicBeta values. `anthropic-workspace-id` takes a string. Of the three, only `anthropic-beta` is an array.